**What goes into the last confirmation pass of a Claude API latency search, and what if my pick flunks it?**

The final re-run is a fresh full pass over the eval holding the baseline (your current setup), each of the two results, and up to two configurations tied with each result. If you set tasks aside earlier, it uses those. Its numbers are the ones that go in the report. A result can fail there in two ways: missing the quality bar, or breaking the limit on the second wait, the other wait time you are holding in check. In either case, take the next configuration in its tied set, or the next eligible one, and re-run that replacement too.